The eval for a recipe-scaling app built on Claude holds baking, stovetop and cocktail cases. Its developer wants to set some aside for study while tuning the prompt, and his first idea is to sort by score and take the bottom rows.

The `/claude-api hillclimb` workflow in Claude's `claude-api` skill, which improves an app against a fixed eval over repeated rounds, rules that out. It divides cases into train, whose transcripts are read to propose changes, and test, which is scored but never read. The split is drawn at random, stratified by each case's first tag, `tags[0]`, and never by baseline score. If his first tag holds the recipe category, he samples randomly within each category, so both sets carry a similar mix. Choosing by score would fill train with pathological cases and steer changes toward the tail.